**Why do all my Claude API failures print the same Go type?**

*I logged `%T` for a few failing calls with the Go SDK, expecting one type per status like the Python classes I remember. An auth failure and a server error look alike. Am I losing information somewhere?*

Nothing is lost. The Claude API Go SDK returns a single type, `*anthropic.Error`, for every non-2xx response, so there are no per-status classes to match. The distinction is in the value. Unwrap it with `errors.As` and read `StatusCode`:

```go
var apierr *anthropic.Error
if errors.As(err, &apierr) {
    fmt.Println(apierr.StatusCode)
}
```

Your auth failure shows 401 there and the server error shows 500. Errors that never became an HTTP response, such as transport failures, are a different type and fail the `errors.As` check.